The header named `anthropic-workspace-id` takes a workspace ID, a value in the form `wrkspc_...`, on raw HTTP requests to the Claude API. Its requirement follows from the scope of the API key that authenticates the call. When that key is scoped to the whole organization, the request has to include the header. Admin API requests are the exception: they refuse `anthropic-workspace-id`, so it stays off those calls even when the key is organization-wide.

```bash
-H "anthropic-workspace-id: wrkspc_..."
```